To learn which release of the Claude library a food-delivery company's menu-description job is running, an on-call engineer has been opening folders inside the container and reading directory names. It is slow, and he is never certain that the folder he found is the one the job loads.

The Anthropic Python SDK (the `anthropic` package) reports this directly. Its `__version__` attribute gives the version being used at runtime, so one line placed in the job answers the question:

```python
import anthropic

print(anthropic.__version__)
```

The check is useful when expected new features are missing after an upgrade, since the likely cause is a Python environment still using an older version. The first number printed, the major version, also determines the Claude API version: requests use the API version that was current when that major version was released.